**Keeping API credentials out of recorded requests**

The `x-api-key` and `Authorization` headers never belong in a recording of Claude API traffic made to diagnose preserved thinking, the check that binds `thinking` blocks to their conversation on models such as Claude Opus 5.5. Save just two things per request: the body and the `anthropic-beta` header. Replay needs no more than that. If a credential does end up in a capture, a warning comes from the replay tool, `drop_block_probe.py`, which works against the first-party API only.